`x-ratelimit-limit-requests`, `x-ratelimit-limit-tokens`, `openai-version` and `openai-processing-ms` make up the list of OpenAI headers marked "not returned" for Anthropic's OpenAI SDK compatibility layer. That layer lets an official OpenAI SDK send requests to the Claude API, mainly for testing and comparing models. The gap matters to code that reads or sets HTTP headers directly. The first two headers have substitutes: the request limit arrives in `x-ratelimit-requests` and the token limit in `x-ratelimit-tokens`. For `openai-version` and `openai-processing-ms`, no substitute header is listed.